The cease-desist skill in Anthropic's claude-for-legal ip-legal plugin takes a specific position on the deadline written into an incoming cease-and-desist letter. According to the skill, the date should be noted, but it does not legally bind the recipient unless a specific statute gives it teeth. The skill does not treat this as a reason to disregard the date: "Ignoring a stated deadline entirely is a choice, not a default." It also says that filing usually follows silence rather than the deadline date.